A November or December 2026 total that is higher today than in a copy you stored before doesn't signal extra billing. Some costs are now reported during the month instead of waiting for its close, and they aren't new charges. To bring stored data up to date, fetch November and December 2026 once more and overwrite your saved rows. This timing change was announced on December 22, 2026 for Claude Enterprise cost and usage reports.